**Q: I see a sensitivity label marked as unblocked in our Claude Enterprise audit log, but nobody remembers removing it. How are these label changes logged?**

Two events cover them, both with a date added of 2026-11-23. `org_sensitivity_label_unblocked` means a label was removed from the organization's blocked labels, and that includes when its Microsoft Entra tenant was disconnected, which could explain your entry. It carries `entra_tenant_id` and `label_id`.

`org_sensitivity_label_blocked` means a label was added to the blocked labels. Besides `entra_tenant_id` and `label_id`, it has `signer_oid_hash`, a hash identifying the Microsoft account that signed in, and `role_template_id`, the ID of that account's Microsoft Entra role. The unblocked event doesn't list those two fields.